**Questions and answers: the Zoom plugin's Rivet orchestrator use case**

*Where is this use case documented?*
It is a guide titled "Rivet Event-Driven API Orchestrator", part of the Zoom plugin. That plugin is a partner-built Claude plugin in the GitHub repository anthropics/knowledge-work-plugins, and its purpose is planning, building and debugging Zoom integrations.

*What does the guide describe building?*
It describes a backend written for Node.js that uses Rivet's typed module clients to bring webhook event handling together with Zoom REST API actions.

*Which of the plugin's skills go with it?*
The guide lists a skill chain of four skills. In the order given, they are rivet-sdk, oauth, rest-api and team-chat.

*What has to be in place before events can be handled?*
The first three steps of the guide's five-step flow cover setup. The developer instantiates one or more Rivet module clients, then registers webhook event handlers, and then starts the receiver or receivers and exposes the `/zoom/events` endpoint or endpoints.

*What do the handlers do?*
The fourth step is to call typed endpoint wrappers from the event handlers, so the API actions are issued from the code that responds to events.

*How does the flow end?*
The fifth step has two parts. The service persists state and tokens, and it returns results that the user can see.

*Is the flow limited to one client?*
It is not. The first step allows one or more module clients, and the third allows more than one receiver and more than one `/zoom/events` endpoint.